The maintainer of an open-source scheduling app receives proposed changes from contributors at all hours. She wants the app tested when a change is proposed, and she also wants to launch a check herself on the morning of a demo, when no change is pending.

Qlane supports both timings. It is a connector in the Claude marketplace that runs an app and tests it in a real browser, and its listing says: "Runs start on a pull request or whenever you ask."

A pull request is a proposed code change submitted for review, so the first trigger matches her contributors' work. The second trigger covers the demo: she asks in a conversation with Claude for a test run, then reads any failed cases along with their steps to repeat and their evidence.